**Q: I'm writing error handling for a tool that edits federation issuers over the Claude API. Is there an endpoint-specific error code I should handle, and where in the response would I find it?**

There is one: `sandbox_egress_restricted`, which arrives with HTTP status 403. The beta Update Federation Issuer endpoint, `POST /v1/organizations/federation_issuers/{federation_issuer_id}`, puts that string in the response body as the value of `error.details.error_code`, so read that nested field when a 403 comes back. The endpoint can also return the Claude API's general HTTP errors, as any method can. Two other statuses are worth handling for this call: 400 when the issuer is archived, in which case you create a new issuer instead, and 409 when the `name` you sent duplicates another in the organization.